**I've shipped plenty of iOS apps, and with real-time video my worry is the screen showing one thing while the session is actually doing another. Does the Zoom plugin for Claude suggest a pattern for Video SDK apps?**

It does. The plugin's iOS Video SDK skill, in Anthropic's knowledge-work-plugins repository, calls this problem UI desync, meaning that the interface falls out of sync with the session. Its advice is "Prefer a deterministic session state machine to avoid UI desync." In such a design, the session is in a defined state, and a given event in that state always leads to the same next state. The recommendation fits the skill's implementation path, in which the app maps participant and media delegate events to UI state and handles leave or disconnect with explicit cleanup.